**Questions and answers on Jamf's "Work on What Matters" campaign**

*What is it?*
"Work on What Matters" is the internal campaign that accompanied Jamf's company-wide rollout of Claude Enterprise, which Jamf bought through AWS Marketplace. Jamf is a large North American software company that manages and secures Apple devices for more than 70,000 customers worldwide.

*What problem was the program answering?*
Documentation, communications drafting, information synthesis and policy navigation were taking significant hours from skilled employees. Leadership wanted a deliberate, governed program instead of organic, inconsistent adoption. Melissa Dunham, Senior Director of Information Technology, gave its central question as: "What would our employees work on if the routine took care of itself?"

*What language does the campaign use?*
Dunham said: "We deliberately avoid words like 'efficiency' and 'optimize,' which feel corporate and cold, in favor of language like 'focus on what only you can do' and 'reclaim your time.'"

*How far did adoption go?*
Anthropic's case study reports 89% active usage among licensed employees within eight weeks of launch.

*What did individual teams do?*
Marketing put 62.5% of its submitted use cases into production, one of the company's highest conversion rates. They included competitive intelligence, SEO optimization, personalized social content at scale and AI-powered live chat. In Enterprise Transformation, a team of 15 strategic program managers, 60% of licensed users were creators of Claude Skills.